**Statistics lab: four ways to misread one experiment**

The data come from Anthropic's test of a single Claude Opus 5.5 agent on the Claude API, with and without a time-matters sentence and an elapsed-time clock.

**Exercise 1: units.** A student asks how many minutes were saved. No such figure is reported. Time runs on the wall clock from an attempt's first request until any agent's last request ends, tool runs included. Since the harness's tools fixed part of that span and a developer's tools run at another speed, results appear as ratios.

**Exercise 2: median or mean.** A "typical-task" value is the median of per-task ratios between two configurations. On HLE (Humanity's Last Exam), the typical question took 14% less time and cost 9% less, while the averages dropped 43% and 37%. Both hold: the changes cut short a few very long questions, which moves a mean much more than a median.

**Exercise 3: intervals and graders.** On the deep-research benchmark DRACO, the typical task took 47% less time at 60% lower cost (average $1.13 USD down to $0.44 USD), and the score was 4.1 points lower. The 95% interval, 2.9 to 5.2 lower, excludes zero. HLE is less settled. Judged by Claude Opus 5, the score was 0.9 points lower, with an interval from 2.5 lower to 0.7 higher, which is no clear change. Claude Opus 4.6, grading second, found 1.9 points lower (0.2 to 3.7 lower).

**Exercise 4: zeros in the data.** A production safety classifier halted some attempts, and each scored 0: three per configuration on DRACO, all on the same task, and 3% to 4% of each configuration's HLE attempts. A student suspects these drive the results. Removing them leaves every finding intact.